`client.beta.sessions.retrieve` looks up one Claude Managed Agents session by ID in the TypeScript SDK and returns its details. Among the fields on the returned object are `status` and `usage`. The method is part of the beta namespace and takes the session ID as its argument, shown here with the example ID `sesn_011CZxAbc123Def456`.

```typescript
const session = await client.beta.sessions.retrieve("sesn_011CZxAbc123Def456");
console.log(session.status, session.usage);
```